`--completion-promise` is the option of the Ralph Loop plugin's `/ralph-loop` command that sets the phrase signaling that a task in Claude Code is complete. It uses exact string matching, so it cannot be used for multiple completion conditions such as "SUCCESS" versus "BLOCKED". The plugin's README follows this limitation with an instruction: "Always rely on `--max-iterations` as your primary safety mechanism." That option stops the loop after a set number of iterations.